**Questions and answers on attribute paths in `anthropic_beta_agents`**

The `anthropic_beta_agents` data source of the Anthropic Terraform provider lists Claude Managed Agents agents under `items`. Several values sit a few levels deep, and these answers give their locations.

*Where is an MCP server's address?* The word `url` occurs twice on the path. An entry in `items.mcp_servers` has a nested attribute named `url`, and inside it is a string also named `url`. That inner string is marked Sensitive.

*Where is the MCP server's name?* It sits beside the address, at `items.mcp_servers.url.name`. It is an ordinary String without the Sensitive marking.

*Where is an agent's IAM role ARN?* The path is `items.execution_identity.aws_role.role_arn`, and the type is String.

*What does `service_account` contain?* It is the second nested attribute of `execution_identity`, next to `aws_role`, and the schema lists no attributes under it.

*How can a configuration find agents on the faster inference mode?* It can compare `items.model.speed`, a string holding either "standard" or "fast":

```terraform
data "anthropic_beta_agents" "all" {}

output "fast_agents" {
  value = [for a in data.anthropic_beta_agents.all.items : a.name if a.model.speed == "fast"]
}
```

*Why would that list matter?* Agents on `fast` get significantly faster output token generation and are charged premium pricing, whereas `standard` is the default.

*Can any model use `fast`?* No. Only some models support it, and an invalid combination of model and speed is rejected at create time.